Amazon Bedrock is the single platform where Claude Fable 5.2 doesn't answer the earlier computer use tool, `computer_20251124`, with a 400. A test that passes on Bedrock therefore says nothing about the Claude API or any other platform, where the same tool is refused. The identifier to use for computer use with this model is `computer_toolset_20260801`.